Archived conversations from the Zoom AI Companion panel can be retrieved with a REST request that carries a user ID in the path and a bearer access token in the `Authorization` header. The address is `https://api.zoom.us/v2/users/{userId}/conversation_archive`. In the Zoom plugin's guide to AI Companion (anthropics/knowledge-work-plugins), this capability is labelled new in September 2025 and is called the Conversation Archives API.

```javascript
const response = await fetch(
  `https://api.zoom.us/v2/users/${userId}/conversation_archive`,
  {
    headers: { 'Authorization': `Bearer ${accessToken}` }
  }
);
```